**Q: I've never seen an ASM file. How is a cell-counting result nested before it gets flattened?**

The flattening guide of the instrument-data-to-allotrope skill, in Anthropic's Bio-Research plugin, gives a simplified example, shortened here to its first sample:

```json
{
  "cell-counting-aggregate-document": {
    "device-system-document": {
      "device-identifier": "VCB001",
      "model-number": "Vi-CELL BLU"
    },
    "cell-counting-document": [{
      "measurement-aggregate-document": {
        "analyst": "jsmith",
        "measurement-time": "2024-01-15T10:30:00Z",
        "measurement-document": [
          {
            "sample-identifier": "Sample_A",
            "viable-cell-density": {"value": 2500000, "unit": "(cell/mL)"},
            "viability": {"value": 95.2, "unit": "%"}
          }
        ]
      }
    }]
  }
}
```

The outer `cell-counting-aggregate-document` holds a `device-system-document` and a `cell-counting-document` array. Inside that array, a `measurement-aggregate-document` carries the analyst, the measurement time and a `measurement-document` array. Quantities are objects with a `value` and a `unit`. Each sample becomes one CSV row, so the guide's full example, with `Sample_A` and `Sample_B`, produces two rows.